Content stays reachable for a read-only principal on Claude Platform on AWS. Session conversation history comes with `GetSession`, batch results with `GetBatchInference`, skill bytes with `GetSkill` and file bytes with `GetFile`. Each of these IAM action names starts with `Get`, so each falls on the readable side of the clean boundary that the `Get*` and `List*` wildcards draw. That boundary results from naming actions verb first and noun second, the AWS convention called `VerbNoun`.